`created_at` windows are one way to poll the Claude Platform Compliance API Activity Feed, using the date-range filters `created_at.gte` and `created_at.lt`. For the two Access Transparency event types, `anthropic_access` (a human view by Anthropic personnel) and `cmek_preserve` (content preservation), each window has to overlap the one before it by 2 business days or more. The feed's usual 1-minute indexing lag does not hold for these types. One of them can become visible up to 2 business days after its `created_at`, so a smaller overlap risks skipping it.